**Q: I assumed our deny list for Claude Desktop's built-in tools was a one-time job. Do I really need to revisit it?**

You do, since Claude Desktop can add new MCP servers of its own for Code tab sessions after you write the list. To learn what they're called, check the `mcp_server_name` value in `tool_decision` events. For every new Desktop server you find, add a rule under `permissions.deny` in the managed settings that reach the session. Adjust the name as you write the rule: each space and each `.` becomes `_`. Existing rules such as `mcp__Claude_Browser` and `mcp__Claude_Code_iOS_Simulator` show the form, with `mcp__` in front of the server name.